**Q: Is `mount_path: 'data.csv'` fine for a file resource in Managed Agents, or `./data.csv`?**

Neither. The `mount_path` of a file resource in a Claude Managed Agents session must be absolute, and both of your versions are relative. Write it as `/data.csv`. With the TypeScript SDK, the path goes in the `resources` entry when you create the session:

```ts
const uploaded = await client.beta.files.upload({ file })
const session = await client.beta.sessions.create({
  /* ... */
  resources: [{ type: 'file', file_id: uploaded.id, mount_path: '/data.csv' }],
})
```

What gets mounted at that path is a session-scoped copy of your upload, so its `file_id` in `session.resources[0]` differs from `uploaded.id`.